Priya maintains a recipe-planning app built some time ago on the Claude API. Each request caps how many tokens the model may spend reasoning before it answers, and she wants to know whether new features should copy that pattern.

The pattern is extended thinking: thinking type `"enabled"` with a fixed thinking budget in `budget_tokens`. Extended thinking is a deprecated setting for earlier models. Its remaining purpose is to cover cases where adaptive thinking isn't available, so the choice for her new features depends on the model. Where adaptive thinking exists, she shouldn't copy the fixed budget.

For the existing code, migration means taking the requests that set `budget_tokens` and moving them to adaptive thinking (thinking type `"adaptive"`) and effort (`output_config.effort`).